Request builders that write every unset option as `null` will hit a 400 error on one Claude Managed Agents session field. That field decides whether the agent waits for tool results or keeps working while calls run, and it expects an object. To keep the waiting behavior, drop the key, which the API treats as `{"type": "disabled"}`. To get the non-waiting behavior, send `{"type": "enabled"}`. The field is `async_tools`, and this Python SDK call leaves it at its default:

```python
session = client.beta.sessions.create(
    agent=AGENT_ID,
    environment_id=ENVIRONMENT_ID,
)
```